**Headers of Get project document metadata**

`anthropic-version` and `x-api-key` are the two headers listed for Get project document metadata, the Claude API compliance endpoint at `GET /v1/compliance/apps/projects/documents/{document_id}/metadata`. Each takes a string value. They differ in one respect: `x-api-key` is marked optional, while `anthropic-version` carries no such marking. A sample version header for this endpoint is `anthropic-version: 2026-10-21`.